A compensation-benchmarking tool checked a new client against Anthropic's file of qualifying customers on a day when one version was current. By the time the admin opens the form to flag the client, a newer version exists, and the form has quietly filled one in.

In the Claude Console, an Organization Admin marks a user profile for Enterprise Frontier Safeguards (EFS) either by following **Add user profile** on the User profiles page or by opening an existing profile and turning on **EFS eligible**. Under **Eligibility list version**, the Console preselects the newest version.

Because this match ran against an older version, the admin must select that older version instead of accepting the default. Storing each list version's ID at download time tells the admin which one to pick.